**The shopping list in my MCP App was empty after the view reloaded in Claude. Bug?**

*Hi all, new to this. Claude added five items through my app tool, which just pushes them into an array in the view's script. Later the view loaded again and everything was gone. I thought Claude would remember what was on screen.*

It's expected behavior. A view is one rendered instance of your MCP App's UI in Claude, and each time it loads again, it starts from your app's HTML. An array that lives only in the view's script doesn't carry over. Store anything that you need to keep on your MCP server. A view can call your own server's tools with `app.callServerTool`, and the user doesn't see an approval prompt for those calls.